`environments.WorkPollerOptions` configures the Go SDK's mid-level work poller for self-hosted Claude Managed Agents environments, and `environments.NewWorkPoller(ctx, client, ...)` builds the poller from it. The fields are `EnvironmentID`, `EnvironmentKey`, `BlockMs`, `ReclaimOlderThanMs`, `Drain` and `AutoStop`. Iteration uses `poller.Next()`, `poller.Current()` and `poller.Err()`.

```go
poller := environments.NewWorkPoller(ctx, client, environments.WorkPollerOptions{
	EnvironmentID:      environmentID,
	EnvironmentKey:     environmentKey,
	BlockMs:            param.Null[int64](),
	ReclaimOlderThanMs: param.NewOpt[int64](2000),
	Drain:              true,
	AutoStop:           param.NewOpt(false),
})
for poller.Next() {
	item := poller.Current()
	_ = item // start a fresh container for this item
}
if err := poller.Err(); err != nil {
	// handle the error
}
```